**The pre-run one-liner**

The pre-run one-liner announces the scope of an eval for a Claude-powered app before the full run begins:

```
N cases × R reps on <model>, ~Z minutes
```

N counts the cases in the full set, R counts the repetitions of each case, and `<model>` names the model to be run. Z is the wall-clock time of the pilot, a trial run on M cases, multiplied by N/M. The line acts as a consent gate: the run proceeds once the developer says yes.